Claude Enterprise in-app surveys show members a short card at a natural break in their work. The break depends on where the member is working. In chat, the card comes after a reply. In Cowork, it comes between tasks. In Claude Code, it comes after Claude finishes responding. The card carries questions, chosen by the organization's admins, about how Claude is helping the team.